The Development Plan in the manager review template of the `performance-review` skill (Anthropic's human-resources plugin) is a table listing a skill, its current level, its target level and the actions to get there:

```markdown
### Development Plan
| Skill | Current | Target | Actions |
|---|---|---|---|
| [Skill] | [Level] | [Level] | [How to get there] |
```

The Compensation Recommendation that follows it is one of four options, promotion, equity refresh, adjustment or no change, and comes with a justification.